**`core_metrics.added` is undefined in my Claude Code usage report parser. Where are the line counts?**

They are one level deeper, under `lines_of_code`. In a record from the beta endpoint `GET /v1/organizations/usage_report/claude_code`, the `core_metrics` object holds the productivity numbers in this shape:

```json
"core_metrics": {
  "commits_by_claude_code": 8,
  "lines_of_code": {
    "added": 342,
    "removed": 128
  },
  "num_sessions": 15,
  "pull_requests_by_claude_code": 2
}
```

Read `core_metrics.lines_of_code.added` and `core_metrics.lines_of_code.removed` for the lines that Claude Code added and removed across all files. The other three values sit directly on `core_metrics`: git commits created through Claude Code's commit functionality, distinct sessions started by the actor, and pull requests created through Claude Code's PR functionality.